**I'm new to these plugins. I assumed the `initiate` command in the equity-research plugin of anthropics/financial-services spells out the whole report-writing process in its own file. Is that how it works?**

Not quite. The file `plugins/vertical-plugins/equity-research/commands/initiate.md` is short and hands the work to a skill, one of the components that Claude for Financial Services bundles into its vertical plugins alongside slash commands and data connectors. Its main instruction to Claude reads:

```text
Load the `initiating-coverage` skill and begin the 5-task workflow to create an institutional-quality initiation report.
```

The command names the skill to load, `initiating-coverage`, tells Claude to start the 5-task workflow, and sets the goal as an institutional-quality initiation report. The five tasks are not listed in the command file. Per the repository's README, outputs are drafts staged for human sign-off and are not investment advice.